**Worked example: taking stock of a half-finished customer setup**

Priya inherits an account from a colleague who began moving one customer to customer-held storage with Enterprise Frontier Safeguards (EFS) on Claude Platform. That arrangement is built from a storage bucket belonging to the customer, a key belonging to the customer, and a linked workspace, so she checks each in turn.

*Bucket.* The Admin API calls registered buckets External Storage and lists them at `GET /v1/organizations/external_storage`. With the Python SDK, Priya filters by the customer's user profile ID:

```python
client = anthropic.Anthropic()

storages = client.beta.organization.external_storage.list(
    user_profile_ids=["uprof_011CZkZCu8hGbp5mYRQgUmz9"],
)

for storage in storages:
    print(storage.id)
```

One ID prints, so the bucket is registered. The filter, `user_profile_ids[]` in the HTTP request, takes up to 10 IDs. An empty entry would match storage that Priya's own organization holds, so she passes only the customer's ID.

*Workspace.* A linked workspace is tied to one customer's user profile, and this customer has one. It is not on Legacy zero data retention (Legacy ZDR), so EFS can be turned on there. Had it been on Legacy ZDR, she would have created a new linked workspace and moved the traffic.

*Key.* The customer uses a key, and it is not attached yet. Until it is, nothing may be sent through the workspace, not even a test request.

Her remaining work is an Admin API request, made with a credential that can attach storage, that attaches the bucket, turns off Anthropic Human Review, and points `transcripts_storage` at the same bucket as `safeguards_storage`. The key can be attached in that request or a later one, and she includes it in the first. If the response is `baa_confirmation_required`, she will create a new linked workspace in the Claude Console instead.